**Checklist: should a shared client library send `inference_geo`?**

A library that calls Claude for several teams cannot attach `inference_geo` (the Messages API parameter that selects where model inference runs) to every request. Three checks come first.

**Check 1: the platform or endpoint**

| Target | Send `inference_geo`? | What controls the location otherwise |
| --- | --- | --- |
| Claude API (first-party) | Yes | |
| Claude Platform on AWS | Yes | |
| Claude Models on Google Cloud (Anthropic managed) | Yes | |
| Claude Models on Google Cloud (Google managed) | Not applicable | Endpoint URL or inference profile |
| Amazon Bedrock | Not applicable | Endpoint URL or inference profile |
| Claude in Microsoft Foundry | Not applicable | For Azure-hosted deployments, the US Data Zone Standard deployment type keeps inference in the United States |
| OpenAI SDK compatibility endpoint | Not available | |

**Check 2: the model.** Support begins with Claude 4.6. Models such as `claude-opus-4-6`, `claude-sonnet-4-6`, `claude-opus-5-6` and `claude-haiku-5-5` accept the parameter. An earlier model responds to a request that includes it with a 400 error. If the library can route to such a model, it has to drop the field on that path.

**Check 3: the value.** Only two strings exist. `"global"` is the default and lets inference run in any available geography for optimal performance and availability. `"us"` confines inference to US-based infrastructure. The library can validate its input against those two values before it builds the request.